The `customer-inquiry-intake` skill in the Claude for Manufacturing plugin stops at its registers, its questions to the customer and its bid/no-bid recommendation on an RFQ (request for quote). If someone asks for machine hours or a price during intake, the skill tells Claude not to estimate them. Claude is instead instructed to say that hours and pricing are the step of another skill, `quote-build`, and that this step comes after the bid is confirmed.